**Deterministic instructions in Claude Code**

A deterministic instruction in Claude Code is one that the user configures and that Claude Code, the harness, applies. It isn't left to Claude, the model, to decide whether to follow it. Hooks, deny rules and managed settings are the examples of this kind. It contrasts with the non-deterministic kind, such as a prompt or `CLAUDE.md`, which the model reads and acts on by its own decision.